**Worked example: correcting outdated context in Claude's legacy memory**

Priya is a developer in a Claude Team organization that still uses the legacy memory experience, where Claude synthesizes her chats outside of projects into a memory summary. Her team has changed its coding conventions, and she wants Claude's context to match.

She begins by checking what is stored. In Settings > Your Claude she selects "Manage" next to Your memory; in the older Settings layout, the path would be Settings > Capabilities and "View and manage memory." The Manage memory modal lists everything Claude remembers about her. The content is work-related, as legacy memory is meant to be: her role and professional context, how she likes to communicate and work, her technical preferences and coding style, and details of ongoing projects. The old convention appears under coding style.

She asks Claude to edit that part of the summary. Then she clicks the pencil icon in the lower left corner of the summary and adds a custom instruction describing the new convention.

Next she looks for the origin of the stale detail. Past chat search is available on paid plans, so she asks, "Can you find our conversation about coding conventions?" Claude's answer carries citations that link to the original chats, together with the option to delete specific conversations. She deletes the obsolete one.

Deleted conversations are removed from the memory synthesis, and memory is updated within 24 hours whenever a conversation is created, modified or deleted. What remains is kept under existing chat data retention policies and is included in data exports. On an Enterprise plan, Enterprise retention policies would also cover chat search and incognito chats.